**How do I pick which conversations deserve a spot as examples in my Claude support prompt? And must they be plain question-and-answer?**

Choose by one test: is the exchange representative of your ideal customer interaction? Anthropic's customer support agent guide sets that standard for the sample interactions you place in a Claude prompt, so a transcript that went badly doesn't qualify as a model to follow.

The samples don't have to be plain Q&A. They can include guardrails, which are limits on what the assistant should say or do, and tool calls, where Claude signals your application to run a tool. The guide's Python Acme Insurance bot touches both. One sample declines a question about commercial insurance, which Acme doesn't sell. Another gathers vehicle and driver details ahead of using the quoting tool.